**Drawing a heart or snowflake for a Slack GIF**

Hearts, snowflakes and similar complex figures can be assembled from polygons and ellipses together, with the points worked out carefully so that the result is symmetrical. Details come next, and a highlight curve on a heart is one example. The palette should be vibrant and complementary, with outlines that contrast: light around a dark shape, dark around a light one. This advice on shape and color belongs to Anthropic's slack-gif-creator skill in the anthropics/skills GitHub repository.